**Force Quit and Task Manager for Claude Desktop**

Force Quit on macOS and Task Manager on Windows close Claude Desktop when the app won't quit. On macOS, press Cmd+Q first. If the app gives no response, open Force Quit with Cmd+Option+Esc, select Claude, and click Force Quit. On Windows, press Ctrl+Shift+Esc to bring up Task Manager and end the Claude process from there.